**Is dictation in the Claude mobile app only for paid plans?**

I assumed speaking prompts was a Pro perk, so I never tried it on my free account. My coworker is on a Team plan and wondered the same thing.

**Answer:** No subscription is required. Dictation, the feature that converts your spoken prompt into text in Claude for iOS and Claude for Android, is available to all Claude users: Free, Pro, Max, Ultra, Team, and Enterprise. Both your free account and your coworker's Team account can use it. The one qualification concerns language rather than plan: support for languages other than English is in beta. If you dictate in Spanish or Japanese, for example, you are using the beta part of the feature whichever plan you have.